A growth analyst named Tomás holds two documents that seem to clash. In a survey, customers said they rely on weekly reports; the usage logs show that few of them open the reports at all. He wants to know which to trust.

The synthesize-research skill in Anthropic's product-management plugin gives Claude a rule for this case: separate what users say from what they do, since behavioral data is stronger evidence than stated preferences. When processing each input, Claude records behaviors as their own category, meaning what users actually did as opposed to what they said they do. For Tomás, the logs carry more weight than the survey answers. The skill also asks Claude to report such a disagreement honestly and investigate further, for example by checking whether the survey and the analytics measured different populations, instead of simply discarding one of them.